**Which setting produces a per-use prompt in a Slack thread**

A private prompt before every single use of a tool appears in a Claude Tag channel thread only under one arrangement: an Owner has applied the organization-wide permission formerly called **Needs approval**, now labeled **Always ask**. A member who picks the same label for a tool on their own personal connector, one added to their claude.ai account, gets a different outcome. Claude skips that tool entirely in the Slack thread and shows no prompt for it. Who chose **Always ask** determines the result.